"Where did this activity come from?" a school board member asks after reading a worksheet that an AI model produced. He wants to know whether such material rests on anything solid or merely resembles good teaching. The evaluation rubrics in the GitHub repository anthropics/k12-teacher-skills, developed jointly by Learning Commons and Anthropic, were written with that question in view.

Their stated goal is AI-generated instructional materials that are explainable and able to be tied to authoritative sources. The authors name three such sources: validated academic standards, learning science research, and high-quality instructional materials. In their words, the aim is that "every output traces back" to these, "not an approximation of them." This is the goal that the two organizations set for the rubrics, which benchmark the quality of K-12 classroom materials generated by the repository's skills.